The command below switches Claude Code to Claude Opus 5.5, a model available under Zero Data Retention (ZDR):

```
/model claude-opus-5-5
```

It is the fix when Claude Code shows `In order to access this model, your organization or workspace must have data retention enabled.` Should the message come back afterward, the model needs to be changed in the place where it was set.